**Short, practical lessons done in Claude**

Between 2 and 7 minutes is all the time that a single lesson requires, and in most lessons the learner spends it doing an exercise directly in Claude. A scientist looking for AI training in that brief, hands-on format will find it in the Claude Academy course called AI Fluency for Scientists (beta).